**Questions and answers on drafting an asset-comps competitive map**

These answers describe the synthesis template of the asset-comps skill in Anthropic's anthropics/life-sciences repository, which maps competitors, ranked at Levels 1 to 4, against a subject drug asset.

*How long is the Bottom line?* It runs about 150 words in total, in one or two short paragraphs. It places the asset in the landscape, names the two or three most direct threats with reasons, says who gets to market first and when, identifies the patients who remain open, and states what would change the picture.

*May it advise a deal or a prescription?* No. It reads the evidence given further down the map and makes no recommendation to invest, license or prescribe.

*What does a drug's paragraph contain?* For a Level 1 or 2 drug, the order is mechanism, key efficacy and safety, major limitations, and finally the comparison with the subject asset. Programs that share a group row in the Main rivals table get one paragraph per group.

*When does a category get its own table?* It gets one when three or more of its Level 2 drugs receive a paragraph.

*Which drugs get only a bullet?* Minor standard-of-care drugs and marketed drugs at Level 3 or 4 are listed under "Other programs", in one or two sentences each. Level 3 and 4 programs still in development appear in the Pipeline table.

*What goes under Competitive Dynamics?* Three short paragraphs cover the landscape at the asset's likely launch (temporal projection), multi-target approaches (combination threats), and novel modalities or approaches (emerging threats).

*Does Sources list every citation?* It doesn't. The numbered list takes only reference-list citations and licensed records, skips whatever is linked inline, and is omitted when there are none.